Seeing `Feedback is turned off by your organization's policy or this environment's settings.` in the Claude Code VS Code extension means that the problem report was blocked from opening. One cause is an organization policy that disables product feedback. The message appears in place of the report form when you type either of the two reporting commands into the prompt box, which are `/feedback` and `/bug`.